Should a tool that joins the `tools` array next month be able to supply fetchable links automatically? On Claude Platform, the answer depends on the filter type chosen for the web fetch tool. If newcomers should count as URL sources without further edits, list the exclusions under `"except"`. If newcomers should stay out, list the permitted tools under `"only"`, which is the tighter choice. Both filter types are values for `client_tool_results` or `server_tool_results` within `url_sources`.

```json
"client_tool_results": {
  "type": "except",
  "tools": [{ "type": "tool_reference", "name": "run_code" }]
}
```